**NotebookEdit and saved cell outputs**

NotebookEdit, the Claude Code tool for editing Jupyter notebooks, clears two things in the file when it replaces a code cell: the cell's execution count and its saved outputs. Replacing means overwriting the cell's source, which is what the default `replace` mode does. To restore the output, re-run the replaced cell, and also re-run any cells that rely on the functions or variables it defines.